**Q: New to this. If I pick the quick draft in the K-12 differentiation skill, what will I actually see?**

Anthropic's k12-lesson-differentiation skill specifies four parts for the draft, all shown in chat:

- One line reads back the source lesson, standard and grade.
- Each tier (below, at and above grade level) gets 2–3 bullets on what changes and why.
- The student work appears at a glance, with each tier's actual tasks, enough to skim and judge coverage.
- One line states what every tier shares (the essential question or core task) and the regroup rule.

The draft borrows its names from the documents it previews, so phases, tasks, tiers and sections are called what the final plan will call them.